Learning, career planning, and academic success are the three purposes for which Claude Academy helps students develop skill in working with AI. The approach is responsible AI collaboration. A student who wants to build AI fluency toward any of these ends is the intended learner for the course named AI Fluency for students, found in the Claude for higher education collection.